**The API provider and Bedrock base URL rows in Claude Code's `/status`**

**API provider** is a row in the output of Claude Code's `/status` command. When the organization's connection in the Enterprise Admin Console (the provider or gateway on its **Connection** page) is a cloud provider, the row names that provider and ends with `(chosen by your organization)`. A second row, **Bedrock base URL**, matters if the organization set a base URL, and it shows the organization's address. Other cloud providers have an equivalent base URL row that shows the address in the same way.